Tomasz is building a dropdown for an internal tool at an architecture studio. It should show the options recorded under one project label category, and he worries that capitalized entries such as "Zurich" will be sorted ahead of lower-case ones such as "berlin".

The Claude API's beta List Project Tag Values endpoint returns those options. The category is a tag key, each tag key has a list of values, and this call lists them:

```
GET /v1/organizations/apps/project_tag_keys/{project_tag_key_id}/values
```

Tomasz substitutes the key's identifier for `project_tag_key_id`. The values are ordered by their lower-case form, so capitalization does not decide the order. "Zurich" is compared as "zurich" and lands after "berlin". If that ordering suits the dropdown, he can display the values in the sequence the endpoint gives them.